For any single budget value, `session.budget_reached` fires at most once. The event is a Claude Managed Agents webhook (beta) indicating that a session reached its budget and paused. Changing the budget arms the event again, so one session can send it more than once if its budget is changed along the way. Budget amounts are expressed in cents, which makes "500" equal to $5.